A phase's `id` is the value that distinguishes it from other phases of a dynamic workflow run in Claude Managed Agents (beta). Its `name` can't serve that purpose, since names aren't guaranteed unique. The events `workflow_run.phase_started` and `workflow_run.phase_ended` tell you which phase is open and say nothing about whether its work finished. For how the run ended, read `workflow_run.status_ended`.